**Configuring a JWT library for Claude sign-in. It wants a key source and an algorithm list. What goes in each?**

For the keys, use the `jwks_uri` value in the discovery document, which is where Anthropic's public keys are published. For the algorithm, allow a single one, the algorithm that your app uses. That is ES256, unless you switched your app to RS256. The discovery document lists more than your app needs, so don't copy every algorithm from it into the allow list. With those two inputs, the library can verify Anthropic's signature on the Sign in with Claude ID token, a JSON Web Token (JWT) of claims about your user. The feature is in beta, and its endpoints, parameters and behavior can change.